**Deciding tool by tool where calls should come from**

Imagine a Claude API request with a sales query tool and a single-record lookup tool, sent to `claude-opus-5-6` with programmatic tool calling available. Giving each tool one route tells the model more clearly how to use it, so the sales query might be reserved for code execution and the lookup for direct calls. Permitting both routes on one tool is allowed but is not the recommended choice. These options are expressed through `allowed_callers`:

```json
"allowed_callers": ["code_execution_20260120"]
"allowed_callers": ["direct"]
"allowed_callers": ["direct", "code_execution_20260120"]
```

The last line is the combined form.